For anything wrapping a cloud API, the path recommended by default in Anthropic's `mcp-server-dev` plugin is a remote streamable-HTTP MCP server, rather than an MCP app, an MCPB bundle or a local stdio prototype. This default comes from the plugin's entry-point skill, which also does the scaffolding for that path inline. That skill is `build-mcp-server`.